# Decision guide: negotiate or escalate?

When Claude runs the `/review-contract` skill from the Legal plugin in Anthropic's knowledge-work-plugins repository, it compares each clause with the organization's playbook of standard positions. These questions separate the YELLOW rating from the RED one.

**Does the clause fall outside the acceptable range, trigger a defined escalation criterion, or pose material risk?** If any of these holds, the rating is RED (Escalate). The clause then requires senior counsel review, outside counsel involvement, or sign-off from a business decision-maker.

**Is the clause off the standard position but still within a negotiable range?** The rating is YELLOW (Negotiate). Such a term is common in the market though not the organization's preference. It needs attention and probably negotiation, and it does not need escalation.

The skill's examples show where the line falls, topic by topic:

- **Liability:** A cap at 6 months of fees against a 12-month standard is YELLOW. Uncapped liability, or the absence of a limitation of liability clause, is RED.
- **Indemnification:** Unilateral indemnification for IP infringement, where the standard is mutual, is YELLOW. Unilateral broad indemnification with no cap is RED.
- **Governing law:** An acceptable but not preferred jurisdiction is YELLOW. A problematic jurisdiction with mandatory arbitration is RED.
- **Renewal:** Auto-renewal with 60-day notice against a 90-day standard is YELLOW.
- **Intellectual property:** Assignment of pre-existing IP is RED.
- **Data protection:** Offering no DPA (Data Processing Agreement/Addendum) when personal data is processed is RED.
- **Restrictive terms:** Unreasonable non-compete or exclusivity provisions are RED.

These ratings are not legal advice, and qualified legal professionals should review them before they are relied upon.